Suppose the model asks in one turn for `navigate`, then `left_click`, then `screenshot`, plus a call to an unrelated tool, and the navigation is refused. The click and the screenshot are not performed, while the unrelated tool still runs. This in-order handling, which stops browser actions at the first failure or refusal, is how the Anthropic TypeScript SDK's beta tool runner, `beta.messages.toolRunner`, treats calls to `browser_toolset_20260801`.